**Test plan: MCP failure paths for a Managed Agents integration**

These cases exercise an application built on Claude Managed Agents (beta) on the Claude API. The agent declares two Model Context Protocol (MCP) servers, each of which requires authentication, and credentials come from a vault attached through `vault_ids`.

**Case 1: mismatched credential URL.** Give one credential an `mcp_server_url` whose path differs from the declared server `url`. *Expected:* the session is created and stays interactive, since creation checks neither credentials nor connectivity. No credential matches, the connection is attempted unauthenticated, and a `session.error` event reports `mcp_authentication_failed_error`. A different subdomain or a non-default port should behave the same way.

**Case 2: connector turned off mid-session.** Start a session, then have an organization admin turn off the MCP connector in the Claude Console. *Expected:* the session keeps running without MCP tools. At the start of each turn it emits two `mcp_connection_failed_error` errors, one per server.

**Case 3: new operations while the connector is off.** Try each of the following and expect a failure:

1. Create a session for this agent, which has MCP servers.
2. Update an existing session so that it gains an MCP server.
3. Validate an MCP OAuth credential in the vault.

Cases 2 and 3 cannot be reproduced on Amazon Bedrock, where the Console setting is not available.

**Case 4: application response.** For every error above, confirm that the application does what the team chose. The platform leaves three options open: block further interaction, trigger a credential rotation, or continue without the affected server's tools.